**A setup script that quietly uses up capacity**

While debugging a shell script for a food-truck menu agent, a developer reruns it a dozen times. Each run creates a session on his self-hosted Claude Managed Agents Docker Compose stack and crashes before sending a message. When the script finally works, the agent's first tool call hangs, though the workers are running.

The empty sessions are the cause. The stack starts 10 workers, and each worker runs one session's sandbox container at a time. A session claims a free worker at creation, not at its first message, and a session that never receives a message holds its worker for up to an hour. With all 10 taken, tool calls from any other session wait.

To confirm, he checks whether this command lists 10 containers:

```bash
docker ps --filter label=cma-server.sandbox
```

Archiving the unused sessions frees workers.